**Decision guide: which module of the Vertex AI course matches your question?**

The Claude Academy course "Claude with Google Cloud's Vertex AI" groups its lessons by topic, so a specific question usually points to one module. This guide covers four of them.

**You have not yet sent a request to Claude through Vertex AI.** Choose "Accessing Claude with the API". Its lessons are accessing the API, Vertex AI setup, making a request, multi-turn conversations, system prompts, temperature, response streaming, controlling model output and structured data.

**You have a prompt and want to measure how it performs.** Choose "Prompt evaluation". The module describes a typical eval (evaluation) workflow, then covers generating test datasets and running the eval. It treats two kinds of grading in separate lessons: model-based grading and code-based grading.

**You want to improve how a prompt is written.** Choose "Prompt engineering techniques". The four techniques with their own lessons are being clear and direct, being specific, structuring prompts with XML tags and providing examples.

**You are interested in a particular Claude capability.** Choose "Features of Claude". It has lessons on extended thinking, image support and citations, and three lessons on caching: "Prompt caching", "Rules of prompt caching" and "Prompt caching in action".

Two topics are easy to look for in the wrong module. System prompts belong to the API module, not to Prompt engineering techniques. Prompt caching belongs to Features of Claude, not to either of the two modules with "Prompt" in the title.